**A test suite that patches `httpx`, after the move to SDK 1.0**

Consider Python tests that fake Claude API responses with a mocking library that patches `httpx`. From August 20, 2026, the Anthropic Python SDK v1.0 sent its traffic through the `httpx2` fork instead. The remedy, which applied equally to tracing libraries that patch `httpx`, was to run this when the application starts:

```python
httpx2.alias_httpx()
```

Code using the `DefaultHttpxClient` helpers could stay as written. Any hand-built transport, `Timeout`, or custom `http_client`, however, had to come from `httpx2`.